Test sign-in is the check to run right after connecting OIDC single sign-on in the Claude for Government setup wizard. To make the connection, an administrator fills in the identity provider's details and selects Connect. From that moment the connection is in force for everyone, the administrator included, which is why Test sign-in should be selected before the administrator signs out.